Keeping one workspace's spending or throughput in check on the Claude API means giving it caps of its own, which never lift the organization's limits any higher. Two exceptions apply. The default workspace accepts no spend limit on Claude Models on Google Cloud (Anthropic managed) or on Claude Platform on AWS, and Claude Platform on AWS also lacks rate limit configuration per workspace. The caps themselves are workspace spend limits and workspace rate limits.